# Briefing: What Claude Code 2.1.32 Introduced

Version 2.1.32 of Claude Code, Anthropic's agentic coding tool for the terminal, brought a new model, a preview feature and several changes to how sessions and skills are handled.

**Model.** Claude Opus 4.6 became available in this release.

**Memory.** Claude started to record and recall memories automatically while it works.

**Agent teams.** This feature for multi-agent collaboration arrived as a research preview. It carries two cautions: it is token-intensive, and it requires an environment variable to be set.

```bash
CLAUDE_CODE_EXPERIMENTAL_AGENT_TEAMS=1 claude
```

**Conversations.** The message selector gained an entry named "Summarize from here", which makes partial conversation summarization possible. The `--resume` flag also got a new default: it reuses the `--agent` value that was specified in the previous conversation.

**Skills.** Two changes affected skills. First, skills defined in `.claude/skills/` within additional directories, meaning those added with `--add-dir`, began loading automatically. Second, the skill character budget was tied to the size of the context window, at 2% of context. A larger context window means a larger budget, so users with larger windows can see more skill descriptions without truncation.

**What needs action.** Of these changes, agent teams is the one with a required setting, `CLAUDE_CODE_EXPERIMENTAL_AGENT_TEAMS=1`. Memory recording and skill loading from added directories were described as automatic, and the `--agent` reuse is a default of `--resume`.